**Who at the customer can unblock spending**

A person holding the Admin or Billing role in the customer's organization is the one to contact when spending stops in Claude Platform OAuth linked billing (beta). Since the response names no cause, ask them to review three places in the Claude Console: Linked platforms, where a cap for your app replaces the default cap for all linked platforms; Spend limits, for the monthly limit; and Billing, to buy credits. A balance above $0 USD isn't conclusive, as certain credits can't pay for these Claude API requests. All three causes return `402 linked_organization_spend_limit_reached`.